Administration and governance on Claude Platform are served by a set of three APIs. Someone looking for the platform's interfaces in that area, as opposed to features like the Files API or the MCP connector, should know them by name: the Admin API, the Compliance API, and the Usage and Cost Analytics API.